**Giving one group Red Team Access and another Defense Access**

A company may want its offensive specialists on one level of cyber access to Claude and its other security staff on another. That split is possible with roles in Claude Enterprise or with workspaces in Claude Console, but a Team plan offers no way to divide access among users. If the company runs several Claude organizations, one application does not cover them all, and every organization applies separately to the Cyber Verification Program.